An analyst comparing Q4 churn rates with Q3, where Q4 has the shorter measurement window, may want the comparison checked. Another may want a review of quarterly revenue work before an exec team sees it, or a logic check on a SQL query and results for a conversion funnel. All three situations are example uses of `/validate-data`, a command in Anthropic's Data Analyst plugin. The churn request is written like this:

```
/validate-data Check my churn analysis -- I'm comparing Q4 churn rates to Q3 but Q4 has a shorter measurement window
```